# Troubleshooting: one Java call shows up as several HTTP requests

**Symptom.** An application calls `client.messages().create(params)` once through the Anthropic Java SDK, yet network logs show two or three requests to the Claude API, with gaps between them.

**Cause.** Automatic retries produce the extra traffic. Out of the box, the SDK repeats certain failed requests a maximum of two times, so three requests for one call is the default ceiling.

**Check what triggered the retry.** Look at the outcome of the earlier attempts and compare it with this table.

| Outcome of the attempt | Retried? |
|---|---|
| Connection error or timeout | Yes |
| 408 Request Timeout | Yes |
| 409 Conflict | Yes |
| 429 Too Many Requests | Yes |
| Any 5xx server error | Yes |
| Response with `x-should-retry: true` | Yes, regardless of status |
| Response with `x-should-retry: false` | No, regardless of status |

The last two rows explain surprises in both directions, such as a 5xx response that was never retried.

**Explain the gaps.** A pause between attempts has one of two origins. When the response included `retry-after`, the SDK waited as long as that header said. Otherwise it applied a short exponential backoff.

**Change the count.** If two retries is the wrong number for the application, set another with `maxRetries` when constructing the client:

```java
import com.anthropic.client.AnthropicClient;
import com.anthropic.client.okhttp.AnthropicOkHttpClient;

AnthropicClient client = AnthropicOkHttpClient.builder()
    .fromEnv()
    .maxRetries(4)
    .build();
```